When a stream breaks, a bike-share operations agent restarts from the user's first message, so a van gets dispatched twice to the same docking station. Looping over the old runner again is no fix either, because a consumed runner cannot be iterated a second time.

The beta tool runner in the Claude TypeScript SDK already keeps what recovery needs. Its `runner.params` property carries the conversation through the last turn that completed; a turn that failed partway through its stream was never appended. Spreading those parameters into a new runner re-issues just the failed turn, and the dispatch calls that had finished are not executed again.

```typescript
// runner was declared with `let` and created with stream: true
runner = client.beta.messages.toolRunner({ ...runner.params });
```

The agent does this in its `catch` block for unparseable tool input or a dropped connection, with a cap on consecutive failures, then iterates the new runner.